**One plugin, several problems, one code**

When marketplace validation in the Claude Enterprise Plugins API finds more than one problem with a plugin, the report supplies a single code for that plugin, taken from the first problem. To see the rest, read the message text, which combines every problem's message in the `error` field. The single code sits in `error_code` on the `plugin_errors` entry. Warnings each carry an `error_code` of their own, and a report in which nothing could be validated identifies the cause through `manifest_error_code`. All of these codes are stable.